Customers who keep sensitive data on premises by running Claude in their own data center, through Claude via AWS AI Factories, were told that an Anthropic safeguards offering will be available to them. At the time of the announcement it was still in public beta. Its name is Enterprise Frontier Safeguards, and Anthropic described its availability in the future tense.